**Q: Claude API beta: how do I fetch one session resource, and how do I remove it?**

Use the path that names both the session and the resource, `/v1/sessions/{session_id}/resources/{resource_id}`. Sending GET to it calls Get Session Resource, which retrieves that single resource. Sending DELETE to it calls Delete Session Resource, which removes it.

```
GET    /v1/sessions/{session_id}/resources/{resource_id}   Get Session Resource
DELETE /v1/sessions/{session_id}/resources/{resource_id}   Delete Session Resource
```

Both requests need two values in the URL, the `session_id` and the `resource_id`, and they differ only in the HTTP method. A GET without the final `/{resource_id}` segment is a different beta endpoint, List Session Resources.